**Inspecting response headers after an API error in Java**

Logging what the Claude API sent along with an error, for instance the `retry-after` values, requires an exception that represents an actual response. The Anthropic Java SDK gives all error-response exceptions one common superclass, so a single `catch` clause covers them. From the caught object, `headers()` returns the headers, and `values("retry-after")` returns a list of that header's values. The class to name in the clause is `AnthropicServiceException`.

```java
try {
    client.messages().create(params);
} catch (AnthropicServiceException e) {
    var retryAfter = e.headers().values("retry-after");
    System.out.println("retry-after: " + retryAfter);
}
```